**The Skill is finished on my laptop. What are my options for getting it into my Claude workspace, and is there a size cap?**

A custom Agent Skill becomes available in a workspace once you upload it, either as a zip archive or as individual file objects. To build the archive:

```bash
zip -r financial_skill.zip financial_skill/
```

For uploading a directory, three helpers exist: `files_from_dir()` in the Python SDK, `Upload::from_dir()` in the Rust SDK, and `ant apply` in the CLI. The Python helper is imported like this:

```python
from anthropic.lib import files_from_dir
```

The total upload must be under 30 MB, measured uncompressed, so the size of the zip file isn't the figure to check. Once uploaded, the Skill is accessible to every API key with access to that workspace.